A researcher comparing literature summaries wants to set aside any run in which the helper agent changed models partway through. So far he has been guessing from shifts in writing style.

The Claude Agent SDK for Python records this directly. The built-in `Agent` tool, which launches subagents, includes `modelsUsed` in its output on both the `"completed"` and `"async_launched"` status variants. The field lists the models used in order, with consecutive repeats collapsed. It is set only when the model was swapped mid-run, so its presence is the signal he needs. On `"async_launched"`, the list covers the models used before backgrounding. `modelsUsed` requires Claude Code v2.1.212 or later, so its absence on older versions says nothing about swaps.

```python
def was_swapped(result: dict) -> bool:
    return bool(result.get("modelsUsed"))
```